What happens to a permission prompt when an agent is working on a pull request in the cloud? For PR Steward, the agent that handles open GitHub pull requests, the answer is denial: a request for permission isn't granted. This applies to sessions in an Anthropic-hosted environment, and the mode that those sessions are started in is auto mode.